**Q: I thought the Claude activity summaries only gave one overall active-user figure. Can I see Claude Code separately from chat?**

You can. Alongside the overall counts, each daily entry from the Claude API's Get Activity Summaries endpoint (`GET /v1/organizations/analytics/summaries`) includes daily, weekly and monthly active user counts under eight prefixes: `chat_`, `cowork_`, `chat_cowork_unified_`, `claude_code_`, `claude_design_`, `claude_tag_`, `office_agent_` and `science_`.

Field names combine the prefix with the period. For your comparison, read `claude_code_weekly_active_user_count` next to `chat_weekly_active_user_count`, or use the `daily` and `monthly` versions such as `claude_code_daily_active_user_count`. Each entry also includes `science_entitled_user_count`. The endpoint is available on the Claude Enterprise plan and requires an API key with the `read:analytics` scope.